**Six components and a hook**

Routing a project, defining it, adapting existing code, setting up deployment, creating subagents and building features are six jobs, each with its own component in one Claude marketplace listing. In that order, the components are `aqua`, `aqua-discover`, `aqua-adapt`, `aqua-deploy`, `aqua-agents` and `aqua-feature`. Alongside them is one hook, `PreToolUse`, which runs before a tool call. All of these are listed as included in the Aqua plugin (AI-powered Quality & Unified Application Engineering).